**How to Use Haloo Trademark Clearance in Claude**

Haloo Trademark Clearance, listed in the Claude marketplace, links Claude to Haloo and offers full trademark clearance search inside Claude. A clearance search checks a proposed mark against existing trademark records for conflicts. The steps below follow the requests that the listing suggests.

**1. Add the connection.** The marketplace page for Haloo Trademark Clearance has an "Add to Claude" link. The listing provides two tools in Claude:

- `search_trademark`
- `get_clearance_report`

**2. Decide the scope before asking.** A single search handles one mark in one jurisdiction. If the brand needs global clearance, plan for a series of separate searches, run jurisdiction by jurisdiction.

**3. Request the search.** Ask Claude to run a clearance search for the new brand name, and say which jurisdiction the search is for.

**4. Respond to conflicts.** When the search finds conflicts, you can ask Claude to suggest alternative name options. Because each search is limited to one mark, clearing an alternative name takes a search of its own.

**5. Move to the application.** With results in hand, ask Claude to draft a trademark application using the best filing strategy given those results.

**6. Repeat for other jurisdictions.** Go back to step 3 for every additional jurisdiction on your list, since a search in one jurisdiction does not cover any other.